**One of our RBAC Groups has no Claude Code managed settings yet, and another has settings I want to overwrite. I'm new to this API, so do I need a create call for one and an update call for the other?**

The same endpoint handles both cases. In the Claude API's beta, Set RBAC Group Claude Code Managed Settings creates or replaces an RBAC Group's Claude Code managed settings:

```
POST /v1/organizations/claude_code/managed_settings/rbac_groups/{rbac_group_id}
```

For your first group, the `POST` creates its settings. For the second, it replaces the settings that exist. Put each group's identifier in place of `{rbac_group_id}`. A `GET` on that path retrieves the group's settings, so you can look at them before replacing them.